Keeping the transcript and resending it after a lost thread become your application's work once you skip the SDK's thread helper for message threads, the Claude Messages API beta that stores a conversation for a short time. What the API needs from such code is small. Every request of the thread carries a `thread` field, and every request names the beta. From cURL the header is:

```
anthropic-beta: message-threads-2026-08-12
```

An SDK's ordinary `create` method takes the same string in its `betas` parameter, written `betas=["message-threads-2026-08-12"]` in Python.